**Starting a custom drag in the Claude beta browser toolset**

A custom drag in the Claude beta Messages API's browser toolset is built from two halves: one action that pushes the left button down and holds it, and another that lets go. The holding half needs a position in viewport pixels, supplied as a `BetaBrowserCoordinateTarget` in `target`, and it may also name a tab through `tab_id`. That half is `left_mouse_down`, and `left_mouse_up` is its partner.

Example input for `left_mouse_down`:

```json
{
  "target": { "type": "coordinate", "x": 60, "y": 200 },
  "tab_id": null
}
```